Tomás, a paralegal, is preparing a short briefing for new colleagues and wants to tell them what a finished AI-assisted review of an agreement looks like, so they know where to find things.

For the `/review-contract` skill in Anthropic's Legal Productivity Plugin, the layout is defined in advance. The skill tells Claude to structure its output under five headings, in this order:

```
## Contract Review Summary
## Key Findings
## Clause-by-Clause Analysis
## Negotiation Strategy
## Next Steps
```

The report therefore opens with the identifying details of the deal, moves to the top issues, and then goes through each major clause in turn. It ends with the recommended approach to negotiating and the specific actions to take. Tomás can tell his colleagues that the clause detail sits third and the action list comes last.